Which value makes a durable key for "this Claude setup is on in this Slack channel"? A developer at a credit union is designing a change log and fears that switching a setup off and on again will orphan old rows.

The Claude Tag API records each such pairing as a Bundle target: one Bundle (the setup) attached to one Slack channel or Slack workspace. The object is `beta_claude_tag_bundle_target` on `beta/organization/claude_tag/bundles/targets`. The same Bundle and channel or workspace always have the same target ID, even after detaching and attaching again, so old log rows keep matching.

The ID is opaque and is never the channel's or workspace's own ID, so it should be stored as returned. The Bundle's ID belongs in the row too, because target requests need both. This API is a beta for Claude Enterprise organizations only.